**The new cached prefix after a mid-conversation change**

The cached prefix, the leading part of a prompt that prompt caching can reuse, was readable again one request after most changes in Anthropic's October 20, 2026 Messages API test on Claude Fable 5.1, Claude Opus 5.5, Claude Sonnet 5.5, and Claude Haiku 5.5. Following a top-level effort change, a mid-conversation system message, or 25 tokens appended to the system prompt, the next request read the new prefix from the 5-minute cache. The exception was a fresh status line at the front of the system prompt, which wrote everything again.